Blocks on dangerous cloud calls can switch off during a rollback of the self-hosted Agent Proxy in Claude Code. A restore may drop or alter the variable that controls them, in which case it needs setting again ahead of the restart. Even then, an earlier proxy version can disregard it, so the dependable limit is what the proxy's cloud identity and saved cloud credentials are permitted to do. The blocks are off unless a fresh `agent_proxy_dangerous_cloud_calls_blocked` line appears in the log after the restart.